**Q: The approval prompt for a custom tool call is still on screen and the user clicks Cancel. Same error result as any other cancellation?**

No, deny the call. Claude Managed Agents (beta, header `managed-agents-2026-04-01`) has two ways to end a custom tool call early in a session with async tools, and the call's state decides which applies. A call that still waits for your confirmation is ended by denying it, and you send no `user.custom_tool_result` for it. The error result, a `user.custom_tool_result` event with `is_error` set to `true`, is for a call whose work you have stopped in your own code. Your Cancel handler should therefore check first whether the confirmation is still outstanding.